**Seeing which Slack channels drive spend on Claude**

To find out how spend on Claude in Slack divides across channels, or across kinds of work, an admin needs a spend report and not a message log. Claude Tag, the product that brings Claude into a team's Slack channels, provides that report on its analytics page, https://claude.ai/analytics/claude-tag. The messages that individual people sent Claude do not appear there. Those requests can be read in the Slack threads themselves by anyone who is in the channel.